**Downloaded a JPEG that Claude made with code execution, and it's slightly bigger than `ls -la` showed in the sandbox. Corrupted transfer?**

A difference of a few kilobytes is expected. On the Claude API, supported image, video, and audio files from the code execution sandbox carry C2PA Content Credentials when you download them through the Files API. The credential is a signed manifest embedded in the file's metadata, and it adds a few kilobytes. As a result, both the size and the checksum of your download differ from those of the copy inside the container.

The picture's visible content is the same. If your code compares a download against a size or hash computed in the container, that comparison will fail for signed formats such as JPEG, so don't treat the mismatch as evidence of damage.